**`/code-review` changes in Claude Code 2.1.347**

`/code-review` changed in two ways in Claude Code 2.1.347. Run with no target in a Graphite or git-town stack of branches, it reviews only the current branch. To cover all of the stack, give it this target:

```
/code-review origin/main...HEAD plus uncommitted changes
```

The labels on its findings changed as well. Findings about security or about your `REVIEW.md` are labeled, and the "Important" label is gone, because any finding with no label is important.